**How to move a thinking workload from the Messages API to Claude Managed Agents**

Suppose an inventory assistant currently calls Claude Opus 5.5 on the Messages API, and each request carries this fragment:

```json
{
  "thinking": {"type": "adaptive", "display": "summarized"}
}
```

The `"adaptive"` type lets Claude determine whether and how much to think. The `display` value asks for summarized thinking, because the default on Claude Opus 5.5 is `"omitted"`. Three steps carry this setup over to Managed Agents.

1. **Leave the fragment behind.** A Managed Agents agent has no `thinking` field. The service chooses the thinking configuration, so `type` and `display` have no `thinking` object to live in.

2. **Work out the thinking mode from the model.** Managed Agents applies adaptive thinking to every model except the Claude 4.5 models. An agent on Claude Opus 5.5 therefore keeps the same kind of thinking that the fragment requested. An agent on a Claude 4.5 model gets extended thinking instead, in which Claude thinks against a token budget.

3. **Rework any screen that showed the reasoning.** A Managed Agents session emits an event named `agent.thinking`, and the name suggests a source for the old summary panel. The event is only a progress signal, and no thinking text comes with it. Connect it to a status line such as "Working on your request", and do not feed it to a component that expects reasoning to print.

After the move, the inventory assistant on Claude Opus 5.5 still thinks adaptively, the team's code no longer sets a thinking type, and the interface reports activity when `agent.thinking` arrives.